**Does my custom prompt get added to the built-in summary instructions?**

*Our planning agent forgets file paths after compaction on demand on the Claude API. I'd like to tack on "keep file paths". Also, the session will get long again afterward. Am I stuck at that point?*

Writing your own summarization prompt is the right fix when the default summary drops something a later turn needs. It isn't added on, however: your prompt replaces the default one. Write it as a full set of instructions for the summary, with file paths as one item.

You aren't stuck later either. A conversation that already starts with a compaction block, the block holding the earlier summary, can be compacted again when it grows long. Compaction on demand is in beta.